**`claude --version` after a Homebrew or WinGet install**

`claude --version` confirms that Claude Code installed correctly through Homebrew on macOS or WinGet on Windows. It prints a version number such as `2.1.211 (Claude Code)`.

```bash
claude --version
```

Should the shell say `claude` isn't found, open a new terminal window and run the command there. The session you installed from still holds its old `PATH`.